The cold-start-interview skill is the setup interview of the privacy-legal plugin in Anthropic's claude-for-legal GitHub repository. During setup it checks three kinds of integration: document storage (Google Drive or SharePoint), Slack, and scheduled-tasks. The skill tells the user that none of the three is required. Core features work with file access alone, and any feature that depends on a missing connector falls back to a manual step rather than failing silently.